**Over-merging in Claude-driven entity resolution**

Over-merging is a failure mode in which the resolver combines entities that are actually distinct. The Claude Cookbook knowledge graph guide, which clusters entity names with `claude-sonnet-5-5` through the Anthropic Python SDK, gives the example of "Gemini 12", a specific mission, possibly being folded into the broader "Project Gemini" because their descriptions overlap. The cost is precision. The other failure mode, names left out of every cluster, costs nodes. Both are worth spot-checking in the resolver's output.